When an agent view session crashes and Claude Code's background service respawns it, an organization with a mandatory launcher wants the new process wrapped as well. The same holds for sessions respawned after an update, for warm standby sessions held ready, for each row's terminal host and session, for the on-demand service behind `claude agents` and background sessions, and for Claude Code relaunching itself to complete an update, whether or not through agent view's restart-for-update action. All of these start through the launcher named in `CLAUDE_CODE_PROCESS_WRAPPER`, which works from v2.1.208 onward on platforms other than Windows.